`prefix_diff.py`, the diff script in the preserved-thinking migration tooling for the Claude API, has limited knowledge of model switches. It passes a round trip through a model that doesn't run the prefix check, identified by its Claude API ID, when the return undoes a change to `system` or `tools`. Beyond that case it doesn't know which models read each other's `thinking` blocks. It flags the first switch, and a return that replays new blocks from the other model, even where the API accepts them. Confirm such findings with the probe.